**Token usage for text and images on Claude Opus 5.6**

Token usage, the number of tokens that a Messages API request consumes, can climb in two places when code moves from Claude Opus 4.6, 4.5 or 4.1 to Claude Opus 5.6. Text is the first: wording that hasn't changed can take up to about 35 percent more tokens. Images are the second: a full-resolution image can use about three times as many tokens as before. If the task doesn't need the extra detail, downsample the image, meaning reduce its resolution, before sending it.